The WorkOS setup flow is the single sign-on (SSO) setup flow found in a Claude organization's settings. For a OneLogin integration on a Team plan, an Enterprise plan, or a Console organization with a parent organization, it supplies the Audience (Entity ID) and the ACS URL. It also supplies the SCIM credentials, which only Enterprise plans and eligible Console organizations use. Contacting Support is not the way to obtain these values. Start the flow first and keep it open next to the OneLogin Admin portal while configuring.